Rashid manages a bike shop and uses Claude the same way every week. He would like to know which of his habits are working and what else is worth trying, based on his own activity instead of generic tip lists.

Claude's monthly recap has a section called "Expanding your skills." Under "Where you're working well with Claude," it lists short notes on habits that are working, each with a check mark. Under "2 things to try" (or "One thing to try"), it shows one or two cards, each with a suggestion from his activity and a button to act on it, such as "Copy a prompt" or "Connect this tool." Either list can be absent. "Learn more" opens reading on AI fluency.

The recap requires memory on and a Free, Pro, Max, or Ultra plan; Team and Enterprise plans are excluded.